**I'm seeing "HTTP error (status 502)" on Claude span exports now, and "Timeout" an hour ago. Is that bad credentials again?**

Probably not; a wrong authentication header usually shows as status 401 or 403. For a Claude OpenTelemetry destination, status 408, 429, or any 5xx likely means your endpoint was overloaded, was limiting the rate of requests, or had an error. "Timeout" likely means the endpoint didn't respond in time.

The time limits are specific: the endpoint must finish the TLS handshake within 5 seconds and send response headers within 5 seconds, and each delivery times out after 10 seconds in total. The Claude API retries both kinds of failure later, a limited number of times.